The cold-start interview of Anthropic's ip-legal plugin (claude-for-legal repository) asks one follow-up in Part 1 about rough volume: how much IP work lands on the user's desk in a typical month, whether clearance requests, enforcement matters, portfolio actions or clause reviews. The answer goes into the practice profile "as context, not a gate." Volume affects the cadence of the `ip-renewal-watcher` agent, but it has no effect on the posture questions.